**A colleague told me IP allowlisting for Claude organizations is a finished, generally available feature. Can I assume it stays exactly as it is?**

No, your colleague has the status wrong. IP allowlisting, which restricts covered requests to an organization's trusted IP ranges, is offered in beta. You use it under your organization's agreement with Anthropic, for example the Commercial Terms of Service and the Service Specific Terms. While the beta lasts, both the settings and the way the feature behaves can change, so don't treat what you see today as fixed when you write internal runbooks or automation around the allowlist.